A bookkeeper at a small landscaping firm pays for Claude and wants to sort out a billing question by talking to someone. She spends twenty minutes hunting for a phone number and finds none, because none exists. Anthropic supports Claude and Claude Console accounts only in writing, through the support messenger and by email. It offers no phone support, no video support and no live chat with its human team. Her path is to open the support messenger from her account and describe the problem there in text.

Enterprise customers have one further route. When an Enterprise organization needs a live working session, it can arrange one through its Anthropic account team.